`'ttl' => '1h'` gives a Claude API prompt cache entry a TTL (time to live) of one hour. In the Anthropic PHP SDK it goes inside the `cacheControl` array on the block being marked for caching, beside `'type' => 'ephemeral'`. For a system prompt, that block is the last text block in the `system:` array.

```php
system: [
    [
        'type' => 'text',
        'text' => $longSystemPrompt,
        'cacheControl' => ['type' => 'ephemeral', 'ttl' => '1h'],
    ],
],
```